**Uploading a new skill version from the command line**

To push a new version of an existing skill to `api.anthropic.com` from a shell, a developer needs the skill's ID in `$SKILL_ID`, an API key in `$ANTHROPIC_API_KEY`, and the files to upload, which must share one top-level directory with SKILL.md at its root.

```bash
curl https://api.anthropic.com/v1/skills/$SKILL_ID/versions \
    -H 'Content-Type: multipart/form-data' \
    -H 'anthropic-version: 2026-10-21' \
    -H "Authorization: Bearer $ANTHROPIC_API_KEY" \
    -F 'files[]=@/path/to/file'
```

This command invokes the Claude API's Create Skill Version endpoint.